**Q: What is Mobbin? I saw it in the Claude marketplace.**

Mobbin is a platform for finding UI (user interface) and UX (user experience) design references. It covers three kinds of products: mobile apps, web apps and websites. Its listing in the Claude marketplace sums up the purpose in one line, "Find UI & UX design references," and describes Mobbin as "the industry standard in UI & UX design references for mobile apps, web apps, and websites." That "industry standard" label is the listing's own description of the platform. Mobbin appears in the marketplace because it can be connected with Claude, which the listing says lets you better research and explore UI and UX design ideas.